**Reading or changing one HubSpot record**

To change one HubSpot CRM record, a caller sends the body `{properties}` with the `PATCH` method, and the only param listed for that call is `idProperty`. Fetching the same record uses `GET`, which takes `idProperty` along with `archived`, `associations`, `propertiesWithHistory` and `properties`. The hubspot plugin in Anthropic's claude-tag-plugins repository documents both operations in its hubspot-api skill, under the path `/crm/v3/objects/{type}/{id}`.

```
GET   /crm/v3/objects/tickets/{id}?properties=subject,content
PATCH /crm/v3/objects/tickets/{id}
```